To learn how many Slack channels an RBAC role covers after an owner or admin rewrites its Claude in Slack assignment, read `channel_count` rather than counting agent IDs. In the Compliance API feed (`GET /v1/compliance/activities`), the `ccr_role_channel_assignment_updated` activity may also list the channel-silo agents (`cagt_...`) assigned after the write, but that list stops at 100 entries while `channel_count` has no cap. The capped, optional list is the `agent_ids` field.